**`Tunnels.Certificates.New` and `Tunnels.Certificates.List` (Anthropic Go SDK, beta)**

`client.Beta.Tunnels.Certificates.New` creates a certificate for a tunnel through POST /v1/tunnels/{tunnel_id}/certificates and returns `*anthropic.BetaTunnelCertificate`. `client.Beta.Tunnels.Certificates.List` issues a GET on the same path and returns that tunnel's certificates as `*pagination.PageCursor[anthropic.BetaTunnelCertificate]`. For both methods, the string argument after the context is the tunnel ID, followed by the method's params struct, and an error is the second return value.

```go
var newParams anthropic.BetaTunnelCertificateNewParams
cert, err := client.Beta.Tunnels.Certificates.New(ctx, tunnelID, newParams)

var listParams anthropic.BetaTunnelCertificateListParams
page, err := client.Beta.Tunnels.Certificates.List(ctx, tunnelID, listParams)
```